**Questions and answers: hosting, permissions and oversight for Zendesk custom agents**

Zendesk custom agents are AI agents, running on Claude, that Zendesk customers create for service work specific to their business. These answers follow Anthropic's Zendesk case study.

**Where does Claude run for these agents?**
Zendesk serves Claude through Amazon Bedrock, because its infrastructure already runs on Amazon Web Services (AWS).

**In which regions does model processing happen?**
It stays in the AWS hosting regions that Zendesk already uses. This helps Zendesk meet its customers' data-residency and governance requirements.

**Do customers take on another cloud subprocessor?**
Zendesk says they do not. By its account, the arrangement means that customers have no additional cloud subprocessor to approve or manage.

**Which security benefit does Zendesk rank first?**
Abhinay Kathuria, Director of AI/ML at Zendesk, said the most important one is that Claude runs through the AWS environment that Zendesk already operates and governs.

**Who controls what an agent can do?**
Each customer decides which actions each of its agents is allowed to take.

**How can a customer watch or test an agent?**
At the time of the case study, Zendesk was shipping tools for this, including a log of every tool call, simulated conversations and A/B testing.

**Why was Zendesk adding those tools?**
Kathuria pointed to a need shared by Zendesk and its customers: "Our customers are asking for exactly the same things we need internally. A lot more agent observability, and how to test these agents in production."